**Giving Claude a place to begin in Slack, Drive or email**

Research for a presentation needs an entry point, and three kinds are suitable in Claude Cowork: the Slack channel where a project was discussed, the Google Drive folder holding its documents, or an email thread about it. For Claude to read the first two, Slack and Google Drive have to be linked, and this is done through connectors. Live dashboards are handled separately, through Claude in Chrome.